A chat summary, an XLSX workbook and a saved report definition are what an owner gets after describing a report pack, or naming one saved earlier, in Anthropic's Small Business plugin. These outputs come from `report-builder`, the skill responsible for the spec, data pull, math and workbook. Because that logic belongs to `report-builder`, Claude is instructed to call it rather than recreate its work. This call is the first step of the `report-pack` skill.